You can hold on to an AWS account even though a different Anthropic organization used it earlier. Make sure the setup file from Anthropic was deployed for this particular Amazon S3 bucket, and repeat the Admin API's activate request. Prior use of part of the setup by another organization (a deleted organization's External Storage can still count), or a bucket name in use in another AWS account, is what the Enterprise Frontier Safeguards beta reports as one object in `failed_checks` with `check` set to `already_registered`.